After a trade show, a sales coordinator named Darius has several hundred new leads to load, plus a handful of existing customers whose records need attention. He wants to know whether Claude's connection to his email platform deals with contacts one at a time, in batches, or both.

The ActiveCampaign connector for Claude lists tools for both. Its contact tools are:

```
list_contacts
get_contact
create_or_update_contact
update_contact
get_top_contacts
get_contact_score_values
list_contact_activities
```

For bulk imports it includes two more:

```
bulk_import_contacts
bulk_import_status_list
```

The trade-show leads are the case for the bulk pair, while the existing customers fall under names such as `get_contact` and `update_contact`. All nine names appear among the tools shown on the connector's page in the Claude marketplace.